**Cold second opinion**

A cold second opinion is a review of an unsupervised Claude Code run by a reviewer that has no memory of how the code was built. To get one, open a fresh session or a sub-agent and have it review the changed code. This is the same sub-agent code review you would run before a pull request, pointed at the unsupervised run. It is recommended for anything that matters.